Streaming thinking summaries is the technique of showing a summary of Claude's reasoning in a stream, followed by the answer. The summary is the readable text that `"display": "summarized"` in the Messages API `thinking` object places in each thinking block. Timing has one model-specific condition. With Claude Opus 5.6 and Claude Sonnet 5.6, the summary arrives after the reasoning ends, so it does not appear while those models are still working through the problem.